**Deleting helpful extras before every commit**

Each time a freelance web developer asks Claude Sonnet 5.5 to adjust a client's restaurant menu site, she removes a new test, a README note, or a small helper file by hand, because the client wants only the agreed edit. Claude Sonnet 5.5 tends to add tests, documentation, and small supporting files that fit a repository's conventions. It does so at every effort level (the setting for how much it thinks), and more at higher effort. The requested change itself stays close to what was asked, and most teams welcome the extras.

To limit changes to explicit requests, add this single paragraph to the system prompt:

```text
When the work the user asked for is done and checked, stop and report. Don't add features, tests, files, docs, or refactors that weren't asked for. If you think one would help, mention it at the end instead of doing it.
```

At `xhigh` and `max` effort, the paragraph reduces these additions and makes changes smaller overall.